`MessageAccumulator.create()` is the static factory that supplies an accumulator in the Anthropic Java SDK. An accumulator builds Claude's final message from streaming events. The factory is called before the stream is opened, and every event is then passed to the instance's `accumulate` method. Streams from `client.beta().messages()` need `BetaMessageAccumulator` instead.

```java
MessageAccumulator accumulator = MessageAccumulator.create();
try (StreamResponse<RawMessageStreamEvent> streamResponse = client.messages().createStreaming(params)) {
    streamResponse.stream().forEach(accumulator::accumulate);
}
```